**`environment_id` can name a pool open to all members**

`environment_id` is the Claude Tag setting for where sessions run, and it accepts the `ccpool_` ID of a self-hosted runner pool. Through the Claude Tag API (beta, for Claude Enterprise organizations), a channel or workspace can be put on a pool that every member may use. The current environment matters too. If the level now sits on a restricted pool, one that only some members may use, changing its environment returns `400` with `runner_pool_restricted`, even when the destination is open to everyone.